# Decision Guide: Placing Material in a claude-code-playground README

An author preparing an entry for anthropics/claude-code-playground, the Anthropic DevRel team's repository of Claude Code setups, skills and demos, follows the template at `_template/README.md`. These cases show where each kind of material belongs.

**You have a screenshot, GIF or short video.** It goes under "Demo", directly or as a link. Binary assets are to stay small, so anything large is linked out.

**You have prompts.** The exact text belongs to "How it was built", either inline or in a `prompts/` folder. That section also asks for the model or models used, the transcript and the iterations, which makes four items in all.

**Your session transcript cannot be shared.** Say why in place of the link. If it can be shared, link to it.

**Something is hard-coded or rough.** Disclose it under "Notes / limitations". The same section takes what you would do differently and anything readers should not rely on.

**The entry has a runtime or build dependency.** Add a row to the Dependencies table with its Name, Version, License (SPDX) and Source. The license is given by its SPDX identifier, for example MIT, Apache-2.0, BSD-3-Clause or ISC. If it is not permissive, flag it in the pull request. With no dependencies at all, write "None".

**The entry names a third-party product, service or mark.** Add one line for it under "Third-party notices": "[Product] is a trademark of [Owner]; use here is descriptive and implies no endorsement." If none is named, delete the section body and write "None".